The `session_id` field on a Claude Managed Agents dream identifies the underlying session that runs the dreaming pipeline. Dreams are research-preview jobs that build a reorganized memory store, and the field points at that session once the dream is `running`. Streaming the session's events reveals, in real time, what the dream is reading and writing. When the dream reaches a terminal state (`completed`, `failed` or `canceled`), the session is archived rather than deleted, which keeps its transcript available.